**"We can always redeploy the old version if it goes badly," right?**

*Question:* My plan for taking self-hosted Claude Managed Agents to 0.20.0 is to swap it in during working hours and put the previous release back if anything breaks. Any holes in that?

*Answer:* There are two. The first is availability: your server is down while you switch releases, so schedule a maintenance window instead of doing it under live traffic. The second is the database. This upgrade includes a migration, meaning a change to the database schema, and that migration can't be undone. Redeploying the old release may therefore not be enough. Rolling back might require restoring a backup, and a restore loses everything written after that backup was taken. Decide beforehand whether you can accept losing those later writes.